A purchasing agent asks Claude to compare price sheets from unfamiliar suppliers in a chat where her Google integrations are connected. Midway through, she sees Claude reading data that has nothing to do with prices.

She should stop Claude. With code execution and file creation, a bad actor can hide instructions in external files or websites. Those instructions can trick Claude into downloading and running untrusted code in its sandbox. They can also lead it to read sensitive data and leak it through an external network request. The exposed information is whatever is in Claude's context, such as prompts, projects, data via MCP (Model Context Protocol) and Google integrations.

Anthropic recommends monitoring Claude while using the feature and stopping it if it uses or accesses data unexpectedly. She can report the incident with the thumbs down function directly in Claude.